**Q: Are any real retail companies past the experiment stage with Claude? A colleague told me Anthropic's retail guide names a few.**

Your colleague is right. Anthropic's Enterprise AI Transformation Guide for Retail named three organizations as already going from pilot to production with Claude: Shopify, L'Oréal and Lotte Homeshopping. The names appear in the chapter "Your retail AI roadmap starts today," where Anthropic invited other retailers to join these companies and to be among the first retailers partnering with it in building the future of retail.